Developers who want a coding agent to work with Tree-Structured Planning (TSP) can find an integration built for that purpose in the Claude marketplace on claude.com. It is offered as a plugin, and its listing credits Tree-Structured Planning as the maker. The plugin carries that same name, Tree-Structured Planning, and appears at https://claude.com/marketplace/plugins/tree-structured-planning.